A backend developer at a publishing house has a script that removes Claude chats, and she wants it to log which conversation was removed each time. She needs to know what the server sends back.

Anthropic's Compliance API describes the reply to `DELETE /v1/compliance/apps/chats/{claude_chat_id}` as a `ChatDeleteResponse` object. Two of its fields serve her log:

- `claude_chat_id` is a string holding the ID of the Claude chat that was deleted.
- `type` is a constant string confirming the deletion. Its value, and its default, is `"claude_chat_deleted"`. The field is optional.

Her script can therefore write `claude_chat_id` to the log. Because `type` is optional, the parser shouldn't be written to require it. The object also carries a deprecated `id` field whose value matches `claude_chat_id`.